Two baselines tell you whether combining Claude models pays off on your tasks. One is the next model down with no partner, and the other is the same model with its effort reduced. Both are simple single-model options that a more complex design has to outperform. The bar is the single model's whole curve of score against spend, across its effort levels. A design that clears it justifies building a multimodel pairing on the Claude Platform, whether an advisor or an orchestrator, and a design that does not should be skipped.